**Just checking how the Zoom plugin's rest-api skill is organized: path names should come from the Cobrowse reference file, and the examples folder is for something else?**

That's correct. In the partner-built Zoom plugin in Anthropic's knowledge-work-plugins repository, the Cobrowse SDK API reference (`cobrowse-sdk-api.md`) is intended for endpoint discovery and inventory: finding out which Cobrowse SDK endpoints exist and what their paths are. The rest-api skill's `examples/` directory, which the reference calls `../examples/`, serves a different purpose. It is there for orchestration patterns, and the reference says explicitly that it should not be used as the canonical source of path names. Take a path such as `/cobrowsesdk/past_sessions` from the reference, whose paths are generated from the official Zoom API Hub `paths` object.